**Retiring a project and wanting a clean break**

A school-scheduling software company is winding down an old Google Cloud project that it once connected to Anthropic. Hoping to sever the tie, a developer removes Anthropic's read-only access, then searches the Verification Portal for a way to detach the project. It is still linked.

The project is a linked cloud account, and such a link can't be undone by the customer. Revoking the verification access takes away what was granted during setup, but the link survives. Moving the account to a different Anthropic organization isn't self-service either.

For both requests, unlinking and moving, the route is to contact the company's Anthropic account team or [Anthropic support](https://support.claude.com/en/articles/9015913-how-to-get-support). The developer asks the account team to unlink the project. Linked AWS accounts and Azure subscriptions follow the same rule.